**FAQ for customer-facing teams: what to say about ZDR on Amazon Bedrock, and when**

Companies that serve Claude to business customers ("end customers") through Amazon Bedrock can sometimes offer them zero data retention (ZDR) on certain models. These answers help sales and support staff describe that offer accurately.

**Engineering has opted the AWS account in and set the retention mode. Can we announce ZDR?**
Not yet. One step remains: your company asks its Anthropic account team to confirm that ZDR is on, and then moves eligible end customers' traffic to that AWS account. Don't tell an end customer that ZDR applies before that.

**What must the moved requests carry?**
Each request includes the user profile ID of the end customer that it belongs to. On Amazon Bedrock, the ID goes in the request body.

**Does ZDR extend to the user profile that we created for an end customer?**
No. The user profiles themselves fall outside ZDR, so avoid wording that suggests they are included.

**The ZDR terms haven't been accepted. Must engineering wait to create user profiles?**
No. Creating user profiles and sending their IDs on requests both work without the terms. Offering ZDR in promptable offerings is what requires accepting them.

**An end customer already has a user profile. Does that qualify them?**
Having a user profile doesn't make an end customer eligible. On the models that the terms cover, ZDR is offered only to eligible business customers, and other end customers' requests get standard retention.